**Checking whether a 14% average drop is spread across tasks**

Sixty-nine of 70 physics problems, taken together, showed about the same average time with or without a time-pressure prompt, yet the full set reported a 14% reduction. The remaining problem accounted for the difference: unprompted, the single Claude Opus 5.5 agent spent around 30 minutes running code on each attempt there. This came from Anthropic's September 24, 2026, measurement of the elapsed-time clock (a seconds counter added before every Claude API request) paired with the "time matters" sentence, and it shows that one outlier can supply that technique's whole mean saving.